A product manager published a launch plan as an artifact in Claude. A discussion thread on it vanished overnight, and he wants to know who removed it and whether reviewers are reading the remarks at all.

An administrator can look in the Compliance API feed (`GET /v1/compliance/activities`). `claude_artifact_commented` covers three kinds of comment activity on a published artifact: adding a comment, changing a thread's resolved state, and deleting a thread. The actor is the user who performed the action, so the record of a deletion names who did it.

The wording of a comment is not in the record; the comment text is stored with the artifact itself. For his second question, the type is `claude_artifact_comments_viewed`, recorded when an artifact's comments are viewed. Both values go in the `activity_types[]` filter.